**Q: Newbie question: I have some folders of skills. How do I give them to my Claude Managed Agents agent on Amazon Bedrock?**

List them in the optional `skills` field of the beta Create Agent endpoint, `POST /anthropic/v1/agents`. The array holds at most 20 folders of skills, and each entry is one of two kinds. A `sandbox_path` entry points to a folder in the session's sandbox. An `s3_mount` entry points to an S3 folder, which is mounted read-only each time the sandbox starts.

```json
"skills": [
  {"type": "sandbox_path", "path": "/opt/skills"}
]
```

Both kinds require the session's agent to have the `read` tool enabled. The S3 kind has further conditions, such as S3 folders and files being turned on for your account.